"Why would we add a second model when one already works?" asks the founder of a language-learning app. His engineer has proposed splitting the exercise generator between two Claude models, and the founder sees only extra plumbing.

The reason is cost. On Claude Platform, a multimodel strategy pairs a lower-cost model with a frontier model so that most tokens are billed at the lower rate. With a single frontier model, every vocabulary drill is billed at that model's rate. With a pair, the lower-cost model handles most of the tokens, and the frontier model accounts for the smaller share.

The engineer has two common patterns to pick from: an executor that escalates hard decisions to an advisor, or an orchestrator that delegates bulk work to lower-cost workers. Both serve the same billing goal.